One hour and one year are the two upper limits to schedule around when calling Claude with a customer's own OAuth credentials in the Linked billing beta of Claude Platform. The year starts at the code exchange, stays fixed however often you refresh, and requires relinking the customer ahead of expiry; it applies to the refresh token. The hour is the most that an access token lasts, so request a new pair of tokens while the current one is still valid.